Debugging a `400` from a Claude Platform user profile write? Check the body for `enforcement_status` and `enforcement_actions` first: Anthropic sets both, and the API rejects a create or update request that includes either one. Next, look for a `null` inside `external_user_details`, because an update can replace a stored value there but can't clear it. Fields that aren't changing can stay out of the body, as only the fields you send are altered by `POST /v1/user_profiles/{id}`.